**Choosing a connector for drug targets or bioactive molecules**

Two drug discovery needs map to two different connectors in Claude for Life Sciences. To identify therapeutic targets and rank them by their disease associations, a researcher has Claude use the Open Targets connector, which reaches the Open Targets Platform. To look up drug-like bioactive molecules, the biological targets of those molecules and quantitative measurements of activity, the right choice is ChEMBL, whose repository is curated manually.